**My workspace provisioning script uses an `org:admin` access token. We're adding Claude Models on Google Cloud (Anthropic managed), so I just point the same token at it, correct?**

No, both the endpoint and the credentials change. On Claude Models on Google Cloud (Anthropic managed), you manage workspaces through the Admin API with that platform's base URL and that platform's credentials. Claude Platform on AWS follows the same rule with its own base URL and credentials.

The options you know from the Claude API, which are a Console Admin API key, an access token with the `org:admin` scope, and a personal or service account key scoped to the organization, are replaced by the cloud platform's credentials there. Make the base URL and the authentication configurable per platform in your script.